Step 4 of the Task 3 valuation workflow in the initiating-coverage skill is precedent transactions analysis, which values the target using multiples from past M&A (mergers and acquisitions) deals. The workflow, published in Anthropic's anthropics/financial-services repository, labels this step optional. Its note reads: "Only if M&A is relevant for this sector/company." When that condition does not hold, the step is not performed.